**Q: Which Claude Code version added a way to read what changed from inside the tool? Anything else in that release?**

That was Claude Code 0.2.37. It added the /release-notes command, which let users view release notes at any time.

The release had one other listed change. The `claude config add/remove` commands began to accept multiple values, separated by either commas or spaces. Those commands did not remain the preferred route for configuration: Claude Code 1.0.7 later deprecated the claude config commands in favor of editing settings.json.